**Is a session budget a hard ceiling in a Claude Managed Agents session with async tools? I'd like to be sure the cost never goes above it.**

It doesn't give you that guarantee. With async tools (Managed Agents beta), the agent makes tool calls from short scripts that it writes. If the session has a budget, the server checks it at two points: ahead of each model request, and whenever a script makes a call. Work that is already open can continue when the cap is reached, so the session's list cost can end up above the budget. The budget still limits cost, and you have to set it when you create the session.